**Which key to request for a marketplace lookup**

Tomás is writing a script for his university's Claude Enterprise organization that fetches a plugin marketplace's details. Before he can test it, the administrator asks him what kind of key to issue and with which permissions.

The script calls Get Plugin Marketplace in the Claude API's Plugins API, `GET /v1/organizations/plugin_marketplaces/{marketplace_id}`. A scope is a named permission attached to a key, and this endpoint accepts three combinations:

- an Admin API key with the `read:plugins` scope
- an Admin API key with the `read:org_audit` scope
- a Compliance Access Key with the `read:compliance_org_data` scope

The third option has a condition: `read:compliance_org_data` is accepted only while the Compliance API is enabled. If it is not enabled for the university, Tomás should ask for an Admin API key carrying `read:plugins` or `read:org_audit`.